The AI Fluency for Students course on Claude Academy has the goal of changing the role that AI plays for a student. It contrasts two roles: a tool that does work for you, and a partner that helps you do your work better. The course sets out to transform AI from the first of these into the second.